**Where does Claude's memory end up under the HIPAA configuration? I figured it syncs to my Claude account and gets cleaned up from there.**

It isn't synced. With the HIPAA configuration applied to a Claude Enterprise organization, auto memory in Claude Code and project memory in Cowork stay on the member's computer and are not copied to the member's account. The memory remains on that machine until someone deletes it. Both kinds of memory are available in local mode sessions, which run on your own computer, and both are covered under Anthropic's Business Associate Agreement (BAA), so they can be used with protected health information (PHI). If memory needs removing, it has to be deleted from the computer that holds it.